A home automation hobbyist has a Model Context Protocol (MCP) server for lights and sensors that starts as a command on their own computer. It has no web address, and they want a Node.js script in which Claude can use it.

Local servers are a case for the Anthropic TypeScript SDK's MCP helpers, imported from `@anthropic-ai/sdk/helpers/beta/mcp`, which convert MCP types to Claude API types. The Claude API's `mcp_servers` parameter is meant for remote servers accessible by URL, so it doesn't fit here. The first step is a connected MCP client, built from two imports:

```typescript
import { Client } from "@modelcontextprotocol/sdk/client/index.js";
import { StdioClientTransport } from "@modelcontextprotocol/sdk/client/stdio.js";

const transport = new StdioClientTransport({ command: "mcp-server", args: [] });
const mcpClient = new Client({ name: "my-client", version: "1.0.0" });
await mcpClient.connect(transport);
```

Replace `mcp-server` with the server's own command. After connecting, calls such as `mcpClient.listTools()` and `mcpClient.getPrompt()` supply values for the helpers.